To have the proxy chosen request by request in Claude Desktop on 3P, an administrator points the app at a proxy auto-config (PAC) file. This choice takes priority over the fixed proxy in `egressProxyUrl` whenever both are configured. One risk comes with it: a PAC file that can't be fetched leaves the app on direct connections. The file's URL goes, as a string, into `egressProxyPacUrl`, supported since version 1.44121.1.